**How do I add a new system instruction halfway through a Claude conversation without losing my prompt cache?**

Use a mid-conversation system message. In the Claude Messages API, append a message with `role` set to `"system"` to the `messages` array at the point where the instruction starts to apply, and leave the top-level `system` field alone. The cached prefix, meaning the start of the prompt that prompt caching reuses between requests, stays valid. The feature needs a supported model, such as `claude-opus-5-6`. A `messages` array might look like this in JSON:

```json
[
  {"role": "user", "content": "Draft the release notes."},
  {
    "role": "system",
    "content": [{"type": "text", "text": "From here on, use British spelling."}]
  }
]
```